Halfway through a routine cleanup of reporting scripts, a data analyst named Aisha hits one subtle question about how two date ranges overlap. Her habit in Claude Code has been to raise the thinking level, ask the question, and then try to remember to lower it again. She often forgets the last step.

There is a lighter option for this case: the word `ultrathink`, placed in the prompt itself. Effort, which she changes with `/effort`, is the session setting for how long Claude thinks. When only the next message needs deeper thought, she can leave that setting where it is and write:

```
ultrathink: can these two date ranges count the same order twice at month end?
```

It fits a single tricky question in the middle of otherwise routine work, and Aisha has no setting to restore afterward.